Whether the database ends up in the goal state decides the score: a match is a pass, and anything else is a fail. To reach that state, an agent converses over several turns with a simulated user and makes calls to domain tools that do things such as issuing refunds, changing flights and looking up reservations. This design belongs to τ-bench, the agentic tool-use benchmark that Sierra publishes as open source.